Running on Amazon Bedrock does not keep the earlier computer use tool, `computer_20251124`, alive for the newest Opus and Sonnet: it is missing there too. Batch requests to those models can't produce 300K of output, and fast mode should be assumed absent unless the docs list it. A workload that depends on any of these three features has a gap on Claude Opus 5.6 and on Claude Sonnet 5.6.